**The write-restricted token in Anthropic Sandbox Runtime (srt) on Windows**

The write-restricted token is the Windows access token under which Anthropic Sandbox Runtime (srt) runs a sandboxed process in its alpha Windows support. Its restricting SIDs (security identifiers) are the sandbox account, `Everyone`, `RESTRICTED`, and one identifier for each `allowWrite` root of the session, a root being a path listed in `filesystem.allowWrite`. With these in place, the process can write in three kinds of location only: the session's `allowWrite` roots, the sandbox account's own profile, and places that `Everyone` may write. The token has no effect on reads.